Aiko wants to send a congratulations email to each coworker who finishes a Claude course. Her script looks for an email address at the top level of each record and finds nothing.

In responses from the Claude API's List Academy Enrollments endpoint (`GET /v1/organizations/academy/enrollments`), the member is described in a nested object named `actor`:

```json
"actor": {
  "email_address": "user@example.com",
  "type": "user_actor",
  "user_id": "user_01WxYzAbCdEfGhJkMnPqRsTu"
}
```

Her code should check `actor.type` before reading the other fields, because other types can be added. For a `user_actor`, `user_id` is the user's tagged ID, and `email_address` is null if the member has no verified address.

This Claude Academy data is available to Claude Enterprise organizations through an Admin API key with the `read:academy` scope. Claude Platform (Claude Console) organizations and organizations with HIPAA readiness enabled are excluded.